**Taking over from a colleague here. She says she linked a Google Cloud project to Anthropic, but its project ID is nowhere on the linked accounts page. Did the link fail?**

Not necessarily. Look for the project number instead. Anthropic's Verification Portal uses two different identifiers for Google Cloud: you type the project ID when you start a link, but the portal then lists the linked project by its project number. Compare the entries at https://portal.anthropic.com/linked-accounts against the project's number, and check that the status on the account's page is **Linked**. Also confirm that you're in the organization your colleague linked from. Its name appears at the bottom of the portal's sidebar, and you can click it to select another.